Someone adding meeting summaries to a calendar product searches for a switch that turns on control over how many tokens Claude spends. No such switch is needed. In the Claude Messages API, the effort parameter is always on for models that support it, and the level is chosen with `output_config.effort` on the request. If the field is left out, the model's default effort level applies, so earlier requests were already running at some level. To pick one, the developer adds the field in the Python SDK:

```python
import anthropic

client = anthropic.Anthropic()
response = client.messages.create(
    model="claude-opus-5-6",
    max_tokens=4096,
    messages=[{"role": "user", "content": "Summarize: budget approved, launch moved to May."}],
    output_config={"effort": "low"},
)
```

Lower levels trade some capability for faster, cheaper responses.